Bursty Claude API traffic with long idle stretches lets prompt cache entries expire between bursts. There are two remedies: fire a `max_tokens: 0` warm-up call at an interval slightly shorter than the entry's time to live, or choose the one-hour lifetime with `ttl: "1h"` and send those calls less frequently. Such timed calls are scheduled re-warms, and they serve no purpose when real requests already come less than 5 minutes apart.